**Verifiable intermediate output: what it delivers**

A verifiable intermediate output is a structured plan that Claude writes while using an Agent Skill and that a script checks before execution. It brings four gains. Errors surface early, ahead of any applied change. Verification is objective because a script performs it. Planning is reversible, since Claude can iterate without touching the originals. Debugging is clear, as error messages point to specific problems.